**What arguments go into `toolRunner` for a Claude Managed Agents session? An agent ID? (TypeScript)**

It takes the session ID first and an options object second:

```typescript
const runner = client.beta.sessions.events.toolRunner(session.id, { tools: [runTests], maxIdleMs: 0 });
```

This creates the session tool runner, the SDK helper that runs allowed custom tool calls, sends their results and reconnects. The `tools` array holds definitions built with `betaZodTool`, and each is named as on the agent: if the agent declares a custom tool `run_tests`, then `runTests` has `name: "run_tests"`. Setting `maxIdleMs: 0` means no idle timeout. Run it beside your own event loop, which handles confirmations and messages, and use the latest `@anthropic-ai/sdk`, because an older runner can run a denied call.